When the goal is to have Claude carry out coding work, as opposed to writing a program that calls the Claude API request by request, the fitting tool is an agentic one that supplies its own agent loop, tool execution, and runtime. Anthropic's product for delegating coding tasks is Claude Code. Client SDKs such as the Python or TypeScript SDK serve a lower-level purpose, because they leave sending requests and handling responses to the developer's code.